January is busy at a neighborhood climbing gym. New members sign up for monthly plans while others ask to stop theirs, and the membership coordinator handles both in Mollie. He wants to know whether an AI agent has tools for each end of a membership.

The tool list of the Mollie MCP server, shown on Mollie's plugin page in the Claude marketplace, covers customers, mandates and subscriptions. It includes `CreateCustomer`, `CreateMandate`, `GetMandate`, `CreateSubscription` and `CancelSubscription`. By their names, `CreateCustomer` and `CreateSubscription` fit a new member, `CancelSubscription` fits a departing one, and the two mandate tools create and get a mandate. Subscriptions are one of the areas that the listing says the server lets AI agents handle through the Mollie API, together with payments and account data. The plugin is added through the page's "Add to Claude" link.